A site may lack content for buyers at the awareness, consideration or decision stage, which counts as a funnel gap. It may skip formats its competitors publish (guides, comparison pages, glossaries, tools, templates) or leave uncovered the topics and keywords those competitors rank for. There may also be room for topic clusters, meaning pillar pages backed by supporting content. Surfacing these omissions and openings is the job of the content gap analysis in `/seo-audit`, a skill in the Marketing plugin of Anthropic's anthropics/knowledge-work-plugins repository.